**Q: How do I add videos to a channel versus a playlist in Zoom Video Management? Are they handled the same way?**

They follow the same pattern on two different paths. In the Zoom Video Management API, as inventoried by the Zoom plugin for Claude in Anthropic's knowledge-work-plugins repository, a channel's videos are managed at `/video_management/channels/{channelId}/videos` and a playlist's videos at `/video_management/playlists/{playlistId}/videos`. On each path, GET lists the videos, POST adds them and DELETE deletes them.

```
GET    /video_management/channels/{channelId}/videos      ListChannelVideos
POST   /video_management/channels/{channelId}/videos      AddChannelVideos
DELETE /video_management/channels/{channelId}/videos      DeleteChannelVideos
GET    /video_management/playlists/{playlistId}/videos    ListPlaylistVideos
POST   /video_management/playlists/{playlistId}/videos    AddPlaylistVideos
DELETE /video_management/playlists/{playlistId}/videos    DeletePlaylistVideos
```

All six operations belong to the Videos tag.